Something is off on Kwame's machine: he is a new test automation hire, his Kobiton tasks in Claude aren't working, and he is wary of running anything that might alter a teammate's configuration. The Kobiton Testing plugin from the Claude marketplace includes a command for this:

```
/doctor
```

The `/doctor` command runs health checks on the Kobiton automate plugin. The checks cover three things: the CLI (command-line interface), the credentials and the profile. They are read-only, so they inspect the setup without changing it, which answers Kwame's worry. Fetching credentials is the job of a separate command in the same plugin, `/setup`, while `/doctor` is limited to checking.